**Finding one person to manage in Claude for Government**

An organization owner who needs to look someone up, change their role, move them to another seat tier or deal with their usage limits works from a single list of everyone in the organization. To shorten that list, the owner can show only one role or one seat tier, and to see accounts that have been deactivated, the owner can include them too. Those options sit under **Filters**, on the **Users** page of the Claude for Government organization admin portal.